A customer-managed key affects a Claude workspace both when it is attached and when it stops working. Attaching it is permanent and turns off some features. Later, on Claude Platform (the Claude API, set up in the Claude Console), revoking or disabling a key that has taken effect can leave requests succeeding for up to an hour, after which requests to the workspace fail. Both points matter when planning a setup for Enterprise Frontier Safeguards (EFS), which is in beta.